**Which toolset option fits which need?**

To switch individual tools of a Claude toolset on or off, set `configs`. To attach a field like `cache_control` to the entry in `tools`, use `tool_configs` in Python or `toolConfigs` in TypeScript. Both work on the browser toolset and the computer toolset, which are in beta in those two SDKs. To define the roots that uploads come from and how download paths are exposed, use `file_policy` (Python) or `filePolicy` (TypeScript), which only the browser toolset offers.